**Q: Our TypeScript service was deployed with no key configured. It crashed, yet our alert on 401 responses stayed silent. A colleague's curl call with no key did get a 401. Why the mismatch?**

Your service never sent a request. When no credential is available, the Claude API's TypeScript SDK fails on the client side before anything goes out, and the Python SDK does the same. With no request there is no response, so code that catches or counts 401s has nothing to see.

The curl call is a different case because it actually reached the API. A request that arrives carrying neither an `x-api-key` header nor an `Authorization` header is answered with 401 `authentication_error`. To catch the missing-credential case in an SDK-based service, alert on the client-side failure too, not only on the status code.